**My manager doesn't use Claude. Doesn't everyone need an account to see an artifact I made?**

Not once it is published. After Claude creates an artifact on Claude.ai, such as an interactive page showing all the versions of your repurposed content, you can publish it. Publishing produces a shareable URL that you can send to other people, and recipients do not need Claude accounts to view a published artifact.

Your manager can simply open the link. The same approach works well for brainstorming and sharing ideas with teammates and other stakeholders.